Paying for an acquisition in stock raises two modeling points: which price sets the exchange ratio (acquirer shares per target share), and what the newly issued shares do to existing holders. The acquirer's current price is the one to use for the ratio, and the dilution from new shares has to be noted. Claude receives both instructions from the merger-model skill, published in Anthropic's GitHub repository anthropics/financial-services.